**My long sessions in Claude Code on the web produce lots of files, and the early ones seem out of reach. Did 2.1.336 do anything for that, or anything else on the web side?**

It did. Claude Code 2.1.336 improved Outputs, where Claude Code on the web shows a session's files and artifacts. A "Show earlier files" button looks for older files in long cloud and Remote Control sessions, and published artifacts appear above files.

Scheduled tasks also changed. When you edit a scheduled task's GitHub trigger, its repository menu now lists the task's own repositories first. This replaces a second menu that could appear below the first one.